To find out which of a team's real components Claude put into a design, select that part of the design. Two signs answer the question. The selected part has an outline in a different color, and the name of the design system component is shown in the Layers list. This applies to designs that Claude builds with a design system, the beta feature that teaches Claude a brand on Pro, Max, Ultra, Team and Enterprise plans (Free is excluded).